**Customers' own words, not an interpretation**

"Customers reported that deliveries arrived later than expected" is a summary, and it gives a business owner an interpretation in place of what people wrote. A line such as "Ordered 2 weeks ago and still nothing — this is unacceptable." — [Gmail] shows the real wording and its origin. Because rewording undermines a report's credibility, Anthropic's Small Business plugin has its review-reputation skill instruct Claude to place exact, origin-tagged quotes under every feedback theme.